To replace a conversation's messages with a summary in the Claude API's beta Messages API, a request can have the whole conversation compacted into one signed `compaction` block, returned by itself. A later request puts that block first in `messages` instead of the messages the block summarizes. The object that asks for this compaction is `BetaSummarizeCompaction`.